**Q: Before installing a Claude Code mod, can I see what commands or tools it adds, and whether it can grab my Enter key?**

Run this check on the plugin:

```
claude plugin validate
```

Claude Code 2.1.333 (November 30, 2026) improved it in two ways that answer your question. It began listing the names a mod spells at its `$.command.register`, `$.tool.register` and `$.agent.register` calls, which register commands, tools and agents. It also began listing mods whose `ui.key` hook may take Enter in the prompt box; `ui.key` is the mod event through which a hook can pass on or take a key pressed in the terminal.

The release also added registered names to `claude plugin validate --json`, with a mark on calls that may register other names.